A podcast producer's engineer wants two-channel, high-quality sound from recorded Zoom interviews, delivered in 30 ms pieces. The audio parameters for Zoom RTMS, listed in the Zoom plugin's manual WebSocket example (anthropics/knowledge-work-plugins), allow part of that plan.

`content_type` is 1 for RTP or 2 for RAW_AUDIO. `sample_rate` is 0 (8kHz), 1 (16kHz), 2 (32kHz) or 3 (48kHz). `channel` is 1 for Mono or 2 for Stereo, and stereo works with OPUS only. `codec` is 1 (L16), 2 (G.711), 3 (G.722) or 4 (OPUS). `data_opt` is 1 for Mixed or 2 for Multi-streams. `send_rate` is the chunk size in milliseconds and must be a multiple of 20, which rules out 30. She picks OPUS for stereo and 40 ms chunks:

```javascript
{
  content_type: 2,
  sample_rate: 3,
  channel: 2,
  codec: 4,
  data_opt: 1,
  send_rate: 40
}
```